**Can someone paste a complete curl command that starts a Claude Managed Agents session with a dollar ceiling? My agent and environment both exist already.**

Here it is, with the beta header included in `HEADERS`:

```bash
HEADERS=(
  -H "Content-Type: application/json"
  -H "x-api-key: $ANTHROPIC_API_KEY"
  -H "anthropic-version: 2026-10-21"
  -H "anthropic-beta: managed-agents-2026-04-01"
)

curl -X POST https://api.anthropic.com/v1/sessions \
  "${HEADERS[@]}" \
  -d '{
    "agent": { "type": "agent", "id": "agent_abc123" },
    "environment_id": "env_abc123",
    "async_tools": { "type": "enabled" },
    "budget": {
      "type": "limit",
      "max_list_cost": { "amount": "2500", "currency": "USD" }
    }
  }'
```

Swap in your own agent and environment IDs. The `amount` is in cents as an integer string, so "2500" sets a hard cap of $25.00, list-priced and in USD only. This request identifies the agent by `type` and `id` and leaves `version` off the `agent` object. Keep the `budget` in this creation call, because a session created without one cannot receive it later.